# Design note: gating CI on Server Card hosting with the MCP Inspector CLI

**Goal.** Fail a pipeline when an MCP Server Card, the JSON document describing a remote server, is hosted incorrectly.

**Command.** The MCP Inspector CLI runs the hosting checks without connecting to the server:

```bash
mcp-inspector --cli --method server-card/check example.com --format json > card-report.json
```

The redirect is deliberate. This report is written only to stdout and `--output` is refused, so redirecting stdout is how you save it.

**Target.** A bare domain such as `example.com` resolves to its AI Catalog at `https://<domain>/.well-known/ai-catalog.json`. The target may also be a card URL, or any URL ending in `/.well-known/ai-catalog.json`. Of the cards a catalog lists, the first 20 are checked in turn and the remainder are reported as skipped.

**What the exit code catches.** Any failed check exits `15` with `server_card_check_failed`. An `Expose-Headers` value that omits `ETag`, which keeps browser clients from revalidating, is one such failure.

**What it misses.**

- Warnings don't fail the run. A wrong media type, plain HTTP and a different `Cache-Control` are all warnings.
- A `400`, `404`, `405`, `406` or `410` is taken to mean that no card is offered, and the remaining checks are skipped. Skips aren't failures, so the exit code is `0`, and a deleted card or a typo in the URL passes.
- Of the five groups (Document, CORS preflight, CORS on GET, Caching, Consistency), Consistency is always skipped because nothing is connected. The web client's browser probe has no counterpart in the CLI.

**Decision.** The job branches on exit `15` and also inspects `card-report.json`.